A small news site has Claude draw charts for its data stories, and the editors want each picture to carry a signed credential. The developer was about to write a script that stamps a home-made tag onto every image after generation.

Before building that, she should look at what the Claude API already attaches. Supported image, video, and audio files that Claude produces with the code execution tool carry signed C2PA Content Credentials when they are downloaded through the Files API. Files created by skills are included. Her charts come from code execution, so she downloads them as usual with the Python SDK, using the generated file's ID:

```python
file_content = client.files.download(file_id)
```

The conditions matter: the behavior is stated for the Claude API, and it covers supported files of those three media kinds.